A person reading the example request and response for creating a Managed Agents deployment (a Claude API beta) can tell each identifier's kind from its first characters. `env_011CZkZ9X2dpNyB7HsEFoRfW` is an environment, `agent_011CZkYpogX7uDKUyvBTophP` is an agent, `depl_011CZkZcDH3vPqd7xnEfwTai` is the deployment itself, and `vlt_011CZkZDLs7fYzm1hXNPeRjv`, listed in `vault_ids`, is a vault. The four ID prefixes are therefore `env_`, `agent_`, `depl_` and `vlt_`.